On the Compliance API Activity Feed for Claude Enterprise, `claude_plugin_updated` means that a new version was uploaded to an existing plugin. A change to the served version, the version that members are given, has a separate event named `claude_plugin_served_version_updated`. The third event, `claude_plugin_deleted`, is emitted when a plugin is deleted on its own, either through the Plugins API or in claude.ai.